**Q: I sent a request to a Covered Model and got a data retention error. That proves our exemption was never applied, doesn't it?**

Not necessarily. A model that the data retention exemption doesn't support fails with that same error, so the error alone has more than one explanation.

For a valid check after finishing setup from the Enterprise Frontier Safeguards (EFS, in beta) application, line up three conditions:

1. The model is a Covered Model (one that requires data retention) that the exemption supports.
2. The request comes from a Legacy zero data retention (Legacy ZDR) workspace.
3. That workspace belongs to an internal use organization.

Under those conditions, a successful request shows that the exemption is active, and a data retention error shows that it isn't.